A survey company must summarize open-ended responses in bulk, with no rush, and is picking a Claude model by cost. The Batch API, which processes requests asynchronously at half the standard token price, sets the rates to compare. Prices are per million tokens:

| Models | Input | Output |
| --- | --- | --- |
| Claude Fable 5.2, Mythos 5.2 | $4 | $20 |
| Claude Fable 5.1, Mythos 5.1, Fable 5, Mythos 5 | $5 | $25 |
| Claude Opus 5.6, 5.5 | $2 | $10 |
| Claude Opus 5, 4.8, 4.7, 4.6, 4.5 | $2.50 | $12.50 |
| Claude Sonnet 5.6, 5.5, 5 | $1 | $5 |
| Claude Sonnet 4.6 | $1.50 | $7.50 |
| Claude Haiku 4.5 | $0.50 | $2.50 |

A job with 10 million input tokens and 1 million output tokens costs $60 on Claude Fable 5.2, $30 on Claude Opus 5.6, $15 on Claude Sonnet 5.6 and $7.50 on Claude Haiku 4.5. The Mythos models have limited availability.